The application's page for Enterprise Frontier Safeguards (beta) confirms a successful submission by showing **In review**, and it lists when to expect a decision and anything to answer or try again. A message at submission that your organization isn't eligible yet means the Verification Portal didn't send the application, so no decision follows. If you find a button such as **Set up organizations** or **Accept terms** where the application would be, your company is already eligible and can proceed to Finish setup.